**Q: I've never touched Zoom's collaborative browsing SDK. Before I dig into code, could you give me the overall order of work?**

The Zoom plugin in Anthropic's knowledge-work-plugins repository has a get-started guide for the Zoom Cobrowse SDK, and it divides the integration into four steps:

1. Get SDK credentials, meaning the SDK Key and SDK Secret from Zoom Workplace.
2. Set up a token server that generates JWTs (signed JSON Web Tokens) server-side.
3. Integrate the customer SDK into your website, so that a customer can start a session and see a PIN.
4. Set up the agent view, an iframe through which agents join the session.

The guide is written for customer-initiated sessions, where the customer starts the session from the website.